# The Microsoft 365 connector and delegated access

The Microsoft 365 connector links Claude to four Microsoft services: SharePoint, OneDrive, Outlook, and Teams. Through it, Claude can search the information in those services, analyze it, and act on it. All six Claude plans offer the connector: Free, Pro, Max, Ultra, Team, and Enterprise.

Access through the connector is *delegated*, which means that Claude works on behalf of the signed-in user and holds no wider rights than that user does. A file that your Microsoft 365 account can't open is out of Claude's reach, and a file that your account can't edit is one that Claude can't change.

Within that boundary, a work or school account separates reading from writing. Operations that change something are called *write actions*, and they apply only when they are on for the organization.

**Documents.** Claude can search and analyze documents across SharePoint sites and OneDrive libraries. With write actions on, it can also create, update, copy, move, rename, and delete files in both services.

**Conversations.** In Teams, Claude reads discussions in channels and chats. Sending a chat or channel message requires write actions. Teams settings and permissions are something Claude can't change in either case.

An organization whose members use work or school accounts has one more control over what Claude reaches: it can block files and email by sensitivity label.

As an example, a person with a work account might ask Claude to find a planning document in SharePoint and rename it. The search succeeds if that person's account can read the document. The rename needs two conditions together: the account must be able to change the file, and write actions must be on for the organization.